**Partial updates to Claude Tag domain entries**

The domain entry update in the Claude Tag API (beta, Claude Enterprise organizations only) is partial. A domain entry is a rule in a Bundle that allows or blocks the requests its `match` object selects. Any field omitted from `POST /domains/{domain_id}` keeps its stored value, and this holds for fields nested inside `match` too. Lists behave differently once they are sent: each one replaces the stored list in full. An update that includes only `match.methods`, for example, overwrites the methods and leaves `ports` and `path_patterns` untouched.